`access_denied` on the redirect, when signing in with Claude (a Beta Service), has two possible causes: the person declined the request, or the person is unable to approve it. Since either may apply, an app shouldn't conclude that the person said no. Tell them that the sign-in didn't complete, and give them a different way to log in to your app.